Data residency pricing, the 1.1x multiplier for US-only inference on Claude 4.6 and later models, depends on the platform. It applies on the first-party Claude API, on Claude Platform on AWS and on Claude Models on Google Cloud (Anthropic managed). On Claude in Microsoft Foundry, it applies to deployments that use the US Data Zone Standard deployment type. Amazon Bedrock and Claude Models on Google Cloud (Google managed) are partner-operated platforms, and they have independent regional pricing in its place.